**I've been tracking `next_page` by hand in Ruby to list federation issuers. Is there an easier way?**

Yes, call `auto_paging_each`. The Anthropic SDKs fetch later pages of Workload Identity Federation (WIF) lists (service accounts, issuers and rules in the Admin API) on demand while you iterate, so you don't manage the cursor yourself. The `ant` CLI fetches further pages too.

| SDK | Iteration form |
| --- | --- |
| Ruby | `auto_paging_each` |
| PHP | `pagingEachItem()` |
| Rust | `auto_pager()` |
| C# | `Paginate()` |
| Java | `autoPager()` |
| Go | `ListAutoPaging()` |
| TypeScript | `for await` |
| Python | `for` |

Archived issuers stay hidden from these lists unless the request includes `include_archived=true`.